An infrastructure engineer at a game studio has to declare two environments for Claude Managed Agents, one in the cloud and one that the studio hosts itself, and she is looking for where that choice is written. In the Anthropic Terraform provider (public beta), the `config` attribute of the `anthropic_beta_environment` resource holds it. `config` offers two optional environment types, `cloud` and `self_hosted`.

The two differ in what can be set inside them. `config.cloud` accepts `networking`, the network configuration policy, and `packages`, the package manager configuration:

```terraform
config = {
  cloud = {
    packages = { pip = ["pandas", "numpy"] }
  }
}
```

The reference page lists no nested attributes for `config.self_hosted`, so the network and package settings are documented only for the cloud type.